**Counting active speakers in a Zoom meeting on Windows**

Reporting how many people are actively speaking takes one call to `GetCount()` in the Zoom plugin's Windows Meeting SDK example. The call is made on a list of active audio users typed `IList<unsigned int>*`, and only after a null check has confirmed that the list exists. The Zoom Windows Meeting SDK delivers that list to the audio listener through the callback `onUserActiveAudioChange`, declared in the header as follows:

```cpp
virtual void onUserActiveAudioChange(IList<unsigned int>* plstActiveAudioUser) = 0;
```

The example then counts with `plstActiveAudioUser->GetCount()`.